**Q: Am I right that Anthropic pitches Claude Code for GxP-regulated software work, legacy code included?**

You are. On its Claude for Life Science Teams page, under legacy code modernization, Anthropic says Claude Code helps engineers navigate legacy scientific codebases and write robust code for GxP-regulated environments. It also says Claude helps catch compliance issues in PR (pull request) reviews before they ship. In its description of Claude Code for life science teams, Anthropic adds that the tool accelerates bioinformatics pipelines and validates scientific software under GxP requirements, and that it can turn computational biology challenges into working code in minutes.